**Q: Which fields get a request rejected if they sit next to `"disabled"` in the `thinking` object? I want a lint rule.**

Flag three: `display`, `budget_tokens` and `block_binding`. The Claude API answers with a 400 `invalid_request_error` when any one of them appears in a `thinking` object whose type is `"disabled"`. One is enough to fail the request.

Apply the same check to `"between_tools"`, the type that Claude Sonnet 5.5 takes in place of `"disabled"` to turn thinking off. Those three fields are refused there as well. The error text follows the pattern `thinking.{type}.{field}: Extra inputs are not permitted`.

A simple way to write the rule is to test for the two off types and then require that `type` be the only key in the object.